**Filtering, paging and sorting a Grafana search**

A Grafana search accepts a `limit` of no more than 5000, alongside a `page` parameter. Results can be narrowed with `query`, `starred`, `dashboardUIDs`, a `type` of `dash-db` or `dash-folder`, and repeated `tag` or `folderUIDs` values. Ordering is set through `sort`, using `alpha-asc` or `alpha-desc`, and the options on offer can be fetched from `GET /api/search/sorting`. Every one of these parameters belongs to `GET /api/search`, as documented by the grafana-api skill in Anthropic's claude-tag-plugins repository.